**Q: I administer our TeamConnect instance and heard that the Mitratech Legal plugin for Claude has tools for custom fields, lookup tables and the like. True?**

Yes. The tool list for Mitratech Legal in the Claude marketplace goes beyond individual records and invoices. For custom fields it has `get_custom_field_definitions` and `get_custom_fields`, and for lookups it has `list_lookup_tables` and `get_lookup_items`. Project-related entries include `get_project_field_catalog` and `list_project_types`. The plugin also offers `get_category_definition`, `list_object_types`, `get_rule` and `get_search_view`. As with the rest of the plugin, the listing says Claude sees only what the signed-in user's Mitratech TeamConnect permissions allow.